`https://auth.claude.com/v1/oauth/token` is the endpoint for the code exchange in Linked billing (Claude Platform OAuth, beta). It accepts an HTTP POST with a JSON body and returns the connection ID and OAuth tokens. In Python, compare the callback's `state` using `secrets.compare_digest` first, then post with `httpx2`, a package that comes with the Anthropic SDK. Here `params` holds the callback parameters and `assertion_file` is the path to your client assertion.

```python
response = httpx2.post(
    "https://auth.claude.com/v1/oauth/token",
    json={
        "grant_type": "authorization_code",
        "code": params["code"],
        "code_verifier": code_verifier,
        "redirect_uri": "https://app.example.com/claude/billing/callback",
        "client_id": "clid_01ABcDeFgHiJkLmNoPqRsTuV",
        "client_assertion_type": "urn:ietf:params:oauth:client-assertion-type:jwt-bearer",
        "client_assertion": assertion_file.read_text().strip(),
    },
    timeout=10,
)
```